Nobody at a wedding-seating planner can add notes to security sign-offs these days, so its lead developer is puzzled when a save is rejected because of a note.

The text she got on the Security posture page in claude.ai reads "This control's attestation has a comment that this page no longer shows for your organization." Data-handling settings prevent some organizations from saving comments on attestations. When a comment was written before such settings took effect, it remains stored with its attestation, and the page simply hides it.

The message tells her what to do: contact the Anthropic account team before clearing the attestation. She should not retry the save in the meantime. Clearing would lift the refusal, but it would also irreversibly delete the hidden comment and end the attestation if it is still in effect.